The file `.github/pull_request_template.md` in the anthropics/claude-quickstarts GitHub repository is the template that structures pull requests to that collection of Claude API starter projects. It has six sections, in this order: Description, Quickstart, Type of Change, Testing, Screenshots and Additional Notes. Screenshots are requested only if applicable, as its prompt states:

```markdown
## Screenshots
<!-- If applicable, add screenshots to help explain your changes -->
```